Four requests often point to the same tool in a Claude Enterprise organization. Finance wants work billed to a cost center or client-matter number. A manager asks which claude.ai projects are the most expensive. A team lead needs figures for just one project or code. An engineer has to feed per-project usage and cost into internal systems. Each can be met with the Usage and Cost Analytics API's beta reports by project and project tag, where a tag is a label placed on a project.